**Undoing a bad plugin release in Claude Enterprise**

A bug report arrives an hour after a plugin build was promoted, and members need the previous build back. Reverting takes the same Plugins API call that shipped the build, with a different value: put the older version's `pluginver_` ID in the body.

```
POST /v1/organizations/plugins/{plugin_id}

{"served_version_id": "<the earlier version's ID>"}
```

When this succeeds, it also cancels any wait and sets the pin again through the API, so subsequent uploads are stored without being served. The field that carries both promotion and rollback is `served_version_id`.